**Q: Edited a gateway policy and redeployed. How long until devs see it?**

For connected Claude Code clients, expect it within an hour. After you change a policy in the `managed` block of the Claude apps gateway's `gateway.yaml` and redeploy, each client picks up the new contents the next time it polls for managed settings. Two exceptions apply. Some changes only take effect when Claude Code is next launched, so a running session won't show those until the developer starts it again. Claude Desktop also doesn't follow this timing, because it has a schedule of its own. The redeploy step matters, since the gateway reads `gateway.yaml` once, at startup.